**Switching to a custom output style in Claude Code**

A custom output style, your own Markdown file of instructions for Claude, is activated in the terminal by running `/output-style <style>` or by running `/config` and selecting it under **Output style**. Claude follows it starting with your next message (before v2.1.251, a switch applied only after `/clear` or a new session). In the terminal, Claude Code reads style files when it starts. If you create or edit one during a running session, restart Claude Code so that it picks up the change.